**A colleague published a quick fix to our skill without going through Terraform. Will my next apply keep their fix as the latest version?**

No, unless the fix is also in your declared files. When a version of an `anthropic_skill` is published outside Terraform, the Anthropic Terraform provider's next plan shows the warning "Skill changed outside Terraform". It proposes to publish the files declared in your configuration as a new version, and the next apply does so. Agents that list the skill without a `version` use the latest version, which will then be yours.

The plan can't show what changed in the skill's files, so it won't tell you what your colleague edited. Get the change from them and add it to your `file` blocks before you apply.